`inference_geo` values all draw from one rate limit pool on the Claude API. A request with either of these settings uses up the same limits:

```text
inference_geo: "us"
inference_geo: "global"
```

Changing from one to the other therefore adds no capacity. The name is spelled `inferenceGeo` in Java and PHP and `InferenceGeo` in C# and Go, and the sharing applies across all of its values.